A bookkeeper for a plumbing contractor is tired of treating every unpaid bill alike. She wants recent invoices separated from the ones that have gone unpaid for a month or two.

The business-pulse skill in Anthropic's Small Business plugin makes that split in the Cash & Finance section of its output template. Under the heading "AR aging," which sorts accounts receivable (money customers owe) by age, there are three buckets:

```markdown
**AR aging**
- 0–30 days: {{CCY}} {{AR_0_30}}
- 31–60 days: {{CCY}} {{AR_31_60}} {{🟡 if nonzero}}
- 61+ days: {{CCY}} {{AR_61}} {{🔴 if nonzero}}
```

The double braces are placeholders for computed values, and `{{CCY}}` is the currency code. The first bucket carries no flag. Any nonzero amount at 31–60 days is flagged yellow, and any nonzero amount at 61+ days is flagged red.